Thinking blocks, which carry Claude's reasoning from one turn of a Claude API conversation to the next, can become invalid when the history around them is edited. Three kinds of change carry this risk: altering the system prompt, altering the tools, and altering earlier messages. Any of these edits can invalidate the thinking blocks that come later in the conversation.